**Q: On the follow-up call that carries the tool result, do I drop `tools` and `tool_choice`? Claude has already picked the tool.**

Ring 1 of Anthropic's "Build a tool-using agent" tutorial, its single-tool, single-turn Python program, keeps them. Both `client.messages.create` calls pass identical values for `model`, `max_tokens`, `tools` and `tool_choice`, and `messages` is the only argument that changes. The first call sends the user message alone. The second sends that message, Claude's tool-calling response and a user message holding the `tool_result` block. Below, `tools` is the list of tool definitions, and `first_messages` and `second_messages` stand for those two histories.

```python
response = client.messages.create(
    model="claude-opus-5-6",
    max_tokens=1024,
    tools=tools,
    tool_choice={"type": "auto", "disable_parallel_tool_use": True},
    messages=first_messages,
)

followup = client.messages.create(
    model="claude-opus-5-6",
    max_tokens=1024,
    tools=tools,
    tool_choice={"type": "auto", "disable_parallel_tool_use": True},
    messages=second_messages,
)
```